When a requester still has to prove who they are, the acknowledgment letter drafted for their Data Subject Access Request (DSAR) tells them that verification does not pause the deadline and that work continues in parallel. The reason is that the clock runs from receipt rather than from the end of identity verification, unless the applicable regime provides otherwise. Any other trigger needs a citation instead of an assumption, and the clock may not be silently suspended for verification. The dsar-response skill in Anthropic's claude-for-legal privacy-legal plugin names this the "clock-start rule."